# How the m5-onboard skill differs across macOS, Linux and Windows

The m5-onboard skill, part of the cwc-makers plugin in the anthropics/claude-plugins-official repository, provisions M5Stack ESP32 devices such as the Cardputer-Adv. It runs on macOS, Linux and Windows, and the first visible difference between them is the name of the serial port. The pyserial library abstracts the lookup, but each operating system presents the port in its own style. The skill's rule is to pass the port in whichever form its port-discovery script, `detect.py`, reports.

| System | Native USB | Bridge chip |
|---|---|---|
| macOS | `/dev/cu.usbmodem1101` | `/dev/cu.usbserial-XXXX` (CH9102) |
| Linux | `/dev/ttyACM0` | `/dev/ttyUSB0` (UART bridge) |

Windows uses names such as `COM3` and `COM4`, and Device Manager → Ports is the place to check when the number is unclear.

Linux and Windows each add an obstacle of their own, and the two behave differently.

On most Linux distros, opening `/dev/ttyUSB*` or `/dev/ttyACM*` without sudo requires membership in a group. The skill names `dialout` for Debian, Ubuntu and Arch, and `uucp` for Fedora. A user outside the group sees `detect.py` locate the port, and then the flash step stops with `Permission denied` or `Could not open port`. Permissions are at fault in that case, not the hardware.

The Windows obstacle concerns esptool, the flashing tool installed through pip. Running `pip install --user esptool` places its executable in `%APPDATA%\Python\Python3XX\Scripts\`. When that folder is missing from PATH, pip prints a warning and other tools do not find the install. Unlike the Linux problem, this one does not stop the skill, because `detect.py` searches that folder directly as a backstop.